The central IT team of a media group oversees several subsidiaries, each a linked organization under one parent, and has been juggling a separate credential per subsidiary to collect plugin files. Anthropic's Plugins API lets a single key cover them. A key with the `read:org_audit` or `read:compliance_org_data` scope, created for all of the parent organization's linked organizations, can call the Download Plugin Version Archive endpoint on behalf of any child organization by adding the `organization_id` query parameter:

```
GET /v1/organizations/plugins/{plugin_id}/versions/{version}/content?organization_id={organization_id}
```

This includes archives from members' personal marketplaces. The child must have access to the Plugins API, which is limited to Claude Enterprise organizations without HIPAA readiness enabled. The `read:compliance_org_data` scope is accepted only while the Compliance API is enabled.